**Q: I saw someone's Claude Code desktop window with a koi pond moving behind the chat. What is that, and where does it come from?**

That matches Theme examples, a plugin in Anthropic's claude-plugins-official repository on GitHub, kept under plugins/theme-examples and released under the Apache License 2.0. It offers twenty animated scenes to paint behind the Claude Code desktop window. Besides the koi pond, there is a lagoon seen from above, a night reef, halftone sunrises, pen-plotter tides, paper gardens, a departure board, a starfield in braille dots and more. You can pick a scene for a whole project or for a single session, and each scene is drawn for either a dark or a light window.